**Webflow SEO & Lead Generation – Automations.app: no account needed, right? Any catch?**

Right. Its listing in the Claude marketplace says that you get prioritized fixes and a verification plan "without needing an account." In other words, the plugin's audit of a Webflow URL produces fixes ordered by priority, along with a plan for checking them, and an account is not a condition for receiving either.

The one caveat that the listing discloses concerns promotion: "Results may end with optional promotion for Automations.app or Poptin services." So an audit from Webflow SEO & Lead Generation – Automations.app might finish with a mention of services from one of those two names. The listing says "may," so this is a possibility, and it describes the promotion as optional.